A researcher runs his stack on a remote development machine but opens the browser on his laptop. The setup asks him to upload a certificate, and he sees several similar files in a data folder. Which one should he move?

Anthropic's mcp-tunnels plugin is specific about this. The certificate authority (CA) for the MCP tunnel is registered in the Claude Console from a browser, often on a different machine than the one running the stack. Only the certificate should leave the host:

```
<deployment-dir>/data/ca.crt
```

It is a PEM file of about 1 KB, and its default location is `~/mcp-tunnel/data/ca.crt`. The two key files in the same folder, `data/ca.key` and `data/tls.key`, must never leave the host. He copies `ca.crt` alone and leaves both keys where they were generated.